Diego reviews a logistics app that was moved to a newer version of its language. He suspects that some tests were deleted or rewritten to make the upgrade pass, and that certain behavior changes have no test at all.

For such a same-stack uplift, the code-modernization plugin's `modernize-verify` command for Claude Code checks both. Its script walks the test files of `legacy/$system` and of the working copy and lists what was removed, added or changed. A removed file, or more than a quarter changed, is a gap for a person to review. The check has a limit: it detects only that files changed, not weakened assertions.

Second, every delta marked Behavioral-silent in `DELTA_CATALOG.md` needs a test in the working copy that names the file of its site. Any delta without one is listed, with the advice to add a characterization test at that site.